**Q: We were wrapping up a thread and Claude Tag offered to handle the next step, though none of us had tagged it. A coworker says he never saw the offer. How is that possible?**

When a channel thread leaves a concrete next step that Claude Tag could take for someone, Claude may offer in that thread to take it. This is part of the default **Respond automatically** behavior.

The offer comes in one of two forms. It can be a one-line reply that everyone can see, or a private suggestion that only the person it's meant for can see. A private suggestion is a card labeled "From Claude, only you can see this." If yours looked like that, your coworker had no way to see it.